Dana schedules piano lessons for a dozen students. She tells the Claude app on her iPhone, "Schedule a lesson with Theo for next Friday at 4 PM," but the event doesn't open properly, so she has gone back to typing each lesson in by hand.

Claude for iOS can prepare event details and add them to a calendar on all Claude plans. When calendar events aren't opening correctly, the checks all concern the calendar app:

- Verify that a calendar app is installed on the phone.
- Check that her preferred calendar app is set as the default for calendar events.
- Make sure the calendar app she is trying to use is up to date.

If trouble continues, she can try restarting Claude for iOS or updating it to the latest version from the App Store.